Late on a Friday, Dan, litigation counsel at an airline caterer, wants a new lawsuit logged before he leaves. Nobody has yet checked for conflicts, and he plans to say he will handle that next week.

The `/matter-intake` skill in the litigation-legal plugin (Anthropic's claude-for-legal repository) treats a conflicts status of `not-run` as a gate. Until the conflicts posture is resolved, the skill will not create `matter.md`, `history.md` or a `_log.yaml` entry, which are the three records that an intake produces.

Dan has three acceptable paths. He can run conflicts now, mark them pending with an owner and due date, or bypass them with a documented rationale. The second and third paths carry conditions of their own. "I'll do it later" is not an acceptable response: one path must be chosen, and the choice is captured in the record.